You resume an agent on a self-hosted Claude Managed Agents server, and after the next risk detection check it's paused again. The resume didn't change whether the agent qualifies for an automatic pause, and each new check can pause an agent that still qualifies. To understand why it happened, compare the agent against the rule in "Pause agents automatically", which it still meets.